**Q: Which scenarios does tfcompat put the two provider builds through? I assume it covers existing state as well as clean creates.**

That's correct. `tfcompat`, the breaking-change tool in anthropics/terraform-provider-anthropic, runs the providers built from checkouts OLD and NEW through four stages:

- `validate`: configurations, plus a reference to every path.
- `fresh`: plans from no state.
- `live`: plans over existing state, both unchanged and edited.
- `destroy`.

Existing state is handled by the `live` stage. After the stages comes a narrowing step: when a workspace changes several values, the tool splits it until the finding covers one value.